Monday's shipping-delay report never arrived at a freight brokerage. The developer searches for the agent session that should have produced it and finds nothing, so there is no transcript to debug.

With scheduled deployments in Claude Managed Agents (beta header `managed-agents-2026-04-01`), the evidence is in the deployment run. Every trigger attempt, successful or not, writes a run record whose ID starts with `drun_`, so failures can be audited independently of the session lifecycle. A successful run carries the `session_id` it created, and that session is followed through the event stream or webhooks as usual. A failed run has `session_id: null` and an `error` that explains why session creation was rejected:

```json
{
  "session_id": null,
  "error": { "type": "environment_archived_error", "message": "environment `env_01abc` is archived" }
}
```

In this excerpt, `type` and `message` show that an archived environment blocked the run before any session existed.